**Decision memos from a Claude vendor comparison**

Claude can draft a decision memo as a follow-up once it has compared vendor proposals in a conversation. The memo synthesizes the comparison data into a recommendation for a CFO or team. A user can ask it to cover the cost comparison, why the recommended vendor fits better than the alternatives, what is given up by not choosing the others, and what to negotiate before signing. The request can also call for professional formatting with tables or charts if needed.